Maximum request sizes on the first-party Claude API are set per endpoint. Messages and Token Counting accept up to 128 MB, the Message Batches API up to 256 MB, and the Files API up to 500 MB. The beta Sessions, Agents, and Environments APIs have the lowest limit, 32 MB. A request over its endpoint's limit fails with a 413 `request_too_large` error. Cloud platforms apply their own size limits.